**If the agent deletes a memory file locally, is it gone from the store?**

*And can I prevent that? Self-hosted sandbox, SDK worker.*

By default it is deleted, and yes, you can prevent it. In Claude Managed Agents (beta), the `EnvironmentWorker` option `memory_sync_deletions` governs this. TypeScript calls it `memorySyncDeletions` and Go calls it `MemorySyncDeletions`.

The default value, `"enabled"` (`environments.MemorySyncDeletionsEnabled` in Go), removes the memory from the store after a later sync confirms that the file is still missing. Choose `"disabled"` (`environments.MemorySyncDeletionsDisabled` in Go) and the worker never deletes anything from the store. The option has no effect on uploads or downloads.